**Reacting to one command, one shell, or one server**

Andre, a release manager, built a `deploy` skill for Claude Code and connects several MCP servers. His logging script fires for every command, and he wants each check tied to the one thing it concerns.

Claude Code hooks do this through the `matcher`, the filter on a hook event, which looks at a different field per event:

- `UserPromptExpansion` filters on command name, meaning his skill or command names.
- `PreSkillShellCommand`, which runs before a shell command in a loading skill, filters on the tool that runs the command: `Bash` or `PowerShell`.
- `Elicitation` and `ElicitationResult` filter on the name of one of his configured MCP servers.

For the deploy log he writes:

```json
{
  "hooks": {
    "UserPromptExpansion": [
      {
        "matcher": "deploy",
        "hooks": [
          { "type": "command", "command": "/path/to/log-deploy.sh" }
        ]
      }
    ]
  }
}
```